**Can Claude reach my own backend during a conversation?**

*I'm building a shop assistant on the Claude Messages API. It chats nicely, but it can't see order status, which lives behind our internal API. Do I have to move to a different product for that?*

You can stay on the Messages API. The feature you want is tool use, which lets you give Claude tools for calling external services and APIs from within the Messages API. Your order-status API is that kind of external service, so you would offer it to Claude as a tool.

This fits what the Messages API is best for: custom agent loops and fine-grained control. Claude Managed Agents is the other way to build, a pre-built agent harness suited to long-running and asynchronous work.